**Questions and answers about upgrading to Claude Haiku 5.5 and the other latest Claude models**

*Does Anthropic publish guidance for leaving an older Claude model?*

Yes. The Claude Platform documentation includes migration guides, and their purpose is to help developers take an application from a previous Claude version to one of the latest Claude models.

*My application will use Claude Haiku 5.5. Is it folded into another model's guide?*

No. Claude Haiku 5.5 has a guide of its own, titled the Claude Haiku 5.5 migration guide, intended for developers coming to that model from previous Claude versions.

*Is the Haiku version number 5.5 or 5.6?*

The Haiku model that the guides cover is Claude Haiku 5.5. The number 5.6 belongs to Claude Opus 5.6 and Claude Sonnet 5.6.

*Which models do the guides treat as the latest?*

There are five of them. Two are at version 5.2: Claude Fable 5.2 and Claude Mythos 5.2. Two are at version 5.6: Claude Opus 5.6 and Claude Sonnet 5.6. The remaining one is Claude Haiku 5.5.

*Should I look up a guide by the model I use now or by the model I want?*

Look it up by the model you want. The guides take their titles from the newer model, so a developer heading for Claude Haiku 5.5 searches for that name instead of the name of the earlier version currently in use.

*Where can I see how Claude Haiku 5.5 compares with other models?*

Performance comparisons are in the Models overview, while detailed API specifications are in the API overview.